**Range limits of `time_bucket_width="1m"`**

`time_bucket_width="1m"` asks the Claude API's beta Get Token Usage By Dimension endpoint, `GET /v1/organizations/analytics/usage`, for one-minute time buckets. With this width, the range from `starting_at` to `ending_at` may span at most 24 hours. The cap drops to 6 hours when `group_by[]` includes `claude_project_id` or a tag, such as `tags.claude_project[cost_code]`. As with any bucket width, `ending_at` has to be in the request.

```
GET /v1/organizations/analytics/usage?starting_at=2026-03-01T00:00:00Z&ending_at=2026-03-02T00:00:00Z&time_bucket_width=1m
```